The Ownership Snapshot is section 7 of the Corporate Development (Corp Dev) tear sheet template, part of the tear-sheet skill in the S&P Global plugin in the anthropics/financial-services repository. It is a compact block showing founder/family control %, private equity (PE) sponsor details and institutional concentration for an acquisition target. The block is conditional: it appears only when the data tools return ownership data, and it is omitted if they return nothing. The template includes it because ownership structure directly affects deal complexity and is relevant to integration considerations.